**How far back can the Compliance API Activity Feed go? I read "6 years" and our organization is three years old, so I'm counting on our full history.**

Six years is the retention period, meaning how long a recorded activity is kept. It doesn't mean older history gets reconstructed. Recording starts when the Compliance API is first enabled for your organization, and anything earlier is not backfilled. If you first enabled it four months ago, expect about four months of entries.

One exception applies to organizations enrolled in Access Transparency. Those events are recorded even while the Compliance API is off, so an enrolled organization's feed can include some Access Transparency events dated before first enablement.